**Troubleshooting Claude Managed Agents cloud environments**

These entries apply to Claude Managed Agents (beta), where an environment is the sandbox configuration that sessions reference by ID. With `limited` networking, the environment's `allowed_hosts` list names hosts that the sandbox may reach.

**Code in the sandbox cannot call the Claude API.** Check whether `allowed_hosts` lets the sandbox reach `api.anthropic.com`, which a `limited` sandbox needs for these calls. If the host is reachable and a call still fails, the API may be rejecting it: some calls from `limited` sandboxes are refused depending on what they do and on which organization the key belongs to. Fewer calls are refused before December 14, 2026. Do not try to fix this by giving the agent a Claude API key or access token. That is ruled out in every kind of environment, even when the credential sits in a vault.

**`web_search` is not searching the sites you listed.** Adding sites to `allowed_hosts` permits them under `limited` networking. To make `web_search` search those sites, also list them in the tool's `allowed_domains`.

**A file written in one session is missing in another.** This is expected. Every session runs in a separate sandbox instance, and sessions that reference the same environment have no common filesystem state.

**A new session cannot use an existing environment.** It may have been archived. In the Python SDK, this call makes an environment read-only and closes it to new sessions:

```python
client.beta.environments.archive(environment.id)
```

Use `client.beta.environments.list()` to see your environments and `client.beta.environments.retrieve(environment.id)` to inspect one. Environments do not expire, and they last until archived or removed with `client.beta.environments.delete(environment.id)`.